`grep` is safe to run alongside other actions and `git push` is not, yet both look like the same kind of thing when Claude sends them as shell commands: an opaque string. Unable to tell which is which, the harness that handles tool calls in a Claude API agent has to run them one at a time. This forced serialization is a scheduling cost of routing actions through the bash tool.